Data residency compliance is the reason that the Zoom plugin's `build-zoom-rest-api-app` skill (in anthropics/knowledge-work-plugins) gives for calling a regional Zoom REST API host. Requests are never forced onto such a host, since `https://api.zoom.us`, the global URL, stays usable in every case. An app that wants to know which region a user belongs to finds it in the OAuth token response, in a field named `api_url`.